Three jobs run at once when a startup tries to convert its first traction into growth that repeats and lasts: getting the product ready for production, hardening the infrastructure it runs on, and building a real company around it. Anthropic's guide "The Founder's Playbook: Building an AI-Native Startup" sets this combination as the goal of what it calls the Launch stage.